**Claude Dashboards: suited questions and checking the numbers**

Claude Dashboards, Anthropic's beta feature for building dashboards from company data (announced October 8, 2026), works well for quick, exploratory questions, according to Anthropic. An example is how this week's signups compare with last month's. Clicking any number reveals the query behind it, and the user can also ask Claude to explain it. Every chart shows when its data was last refreshed.